**Decision guide: is Programmatic Tool Calling right for this agent?**

Programmatic Tool Calling (PTC) is a Claude API capability in which Claude writes code that invokes tools inside the Code Execution environment, so that each invocation does not have to travel back through the model. Four questions show whether a task has the traits that PTC addresses.

*Does the task need many tool invocations?* The latency benefit of PTC applies to multiple calls. Running them from code substantially shortens the end-to-end time compared with one model round-trip per call.

*Are the results large?* Bulky responses, such as records carrying receipt URLs, approval chains and merchant details, are the kind of output where PTC shows its value.

*Does one call depend on the analysis of another?* A sequential dependency chain means that a later tool can be called only after earlier results have been processed. Combined with many calls and large results, this makes a task an ideal PTC candidate.

*Is the tool outside your control?* You may be unable to modify a third-party API or tool directly. PTC still helps in that case, because the code that Claude writes is invoked in the Code Execution environment and reduces how much context those tools take up.

The Claude Cookbook tutorial on PTC, published November 24, 2025, uses a mock expense API designed around these traits. Each employee may have 100+ expense line items to fetch, parse and aggregate. The budget-lookup tool, `get_custom_budget`, can be called only once the expenses reveal who went past the standard $5,000 quarterly travel budget.